Priya has built a plugin for her team's agent, and it sits in a folder inside their repository. She is writing the agent with the Python Agent SDK (the `claude-agent-sdk` package) and wants to know how to describe that folder so the SDK can load it.

The type she needs is `SdkPluginConfig`, the TypedDict that configures plugin loading in the Python Agent SDK:

```python
class SdkPluginConfig(TypedDict):
    type: Literal["local"]
    path: str
```

It has two fields. `type` must be the string `"local"`, because local plugins are the only kind currently supported. `path` points to the plugin directory and can be absolute or relative. Since Priya's plugin lives in a subfolder, a relative path is enough:

```python
{"type": "local", "path": "./release-plugin"}
```

No other value is valid for `type`, so a plugin has to be available as a directory that `path` can name.